# Decision guide: one Claude model, an advisor, or decomposition?

Agent workloads on the Claude API are usually spiky in difficulty: many tasks are routine and a few need real judgment. Sending all of them to one model tier means over-paying on the easy ones or under-delivering on the hard ones. Two model routing patterns address this mismatch.

**The advisor tool (beta).** A cheaper model, the driver, does the legwork, and a more capable model, the advisor, stays on call. When the driver can't confidently complete a task, it consults the advisor. The higher rates, such as Opus rates, apply only to the turns that need high intelligence.

**Task decomposition.** The task is split into pieces, and each piece goes to the cheapest model that can handle it.

| Your situation | Consider |
|---|---|
| Most tasks are routine, and a cheap signal marks the hard ones | Advisor tool, with the consult gated on that signal |
| The hard cases can be spotted only through judgment | Be cautious with the advisor tool |
| The work separates into planning or judgment and mechanical execution | Decomposition |
| A step is deterministic | Possibly no model at all for that step |

The second row needs explanation. The advisor pattern works best when something inexpensive decides whether to consult; in claims processing that could be a payout threshold or a fraud score band. Leaving the decision to the driver asks it to recognize hard cases, which takes the same judgment it lacks.

When decomposing, assign models by the kind of work. Planning and judgment tend to warrant a bigger model. Once a plan exists, carrying it out is often mechanical enough for Haiku.